Three signs on a tunnel's page in claude.ai are worth checking before you deploy a Claude Enterprise MCP tunnel stack with Docker Compose. Look for the label **Beta token**, for a **Beta** badge, and for whether a **Connect tokens** section is missing. Any one of these marks the existing tunnel as a research preview tunnel, which means reading "Upgrading from research preview" ahead of the setup steps.